In the merchant agent of Claude for commerce, an open-source blueprint for commerce agents built on Claude, a staged change is a proposed write that has not been applied yet. Listing updates, price changes, inventory actions, promotions, and campaigns all take this form. The server generates each staged change's ID, and the operator sees the proposal as a preview card. It applies only after a person approves it outside the conversation.